**Which identifier to use for idempotent webhook handling (Claude API beta)**

Idempotent handling of Claude API beta webhooks needs a value that is unique to one event. A resource ID does not serve, since it names an agent, session or other resource and not the event itself. That rules out the deprecated `id` nested in `data`, which points to whichever resource the prefix of `data.type` names. The value meant for idempotency is the `id` at the outer level of the `BetaWebhookEvent` payload, beside `type`, `created_at` and `data`.